**Q: Multi-turn history with thinking blocks, refused in a Claude batch. Strip them before retrying on another model?**

You can leave them in. When a request in a Message Batch is declined by a safety classifier (result type `succeeded`, stop reason `refusal`) and you retry it on a second model, thinking blocks can stay in the conversation history. The part that needs review is the request's settings. They have to fit the model that receives the retry, so changing only the `model` value and copying the other fields unchecked isn't enough. Go through the fields in `params` and confirm each one suits the second model, for example `claude-opus-4-8`, before you resubmit in a second batch or as a normal Messages API request.